Lowering `Effort` under `OutputConfig` is how the Anthropic Go SDK reduces the depth of thinking, Claude's internal reasoning, on Claude Opus 5.6, Claude Sonnet 5.6 and Claude Opus 5.5. The parameter defaults to `medium` on these Claude API models. It is the control to use because the alternative a developer might try, `anthropic.ThinkingConfigParamUnion{OfDisabled: &anthropic.ThinkingConfigDisabledParam{}}`, returns a 400 on all three models at every effort level.